When a Claude Enterprise organization wants one of its Plugins to inherit its marketplace's default installation setting again, the organization-wide setting has to be removed. Doing so does not clear any RBAC Group's own setting for that Plugin, and those group settings remain. The request that does this is the Claude API's Remove Plugin Installation Setting endpoint, `DELETE /v1/organizations/plugins/{plugin_id}/installation_settings/{target}`, called with the literal `organization` as the `target`.